**Five mistaken beliefs about offering ZDR through Amazon Bedrock**

Setting up zero data retention (ZDR) for end customers on Amazon Bedrock includes changing an AWS account's retention mode to `none`, which blocks any model that would store requests or responses. That change belongs only in accounts that have ZDR, and not where the account or project serves Claude Fable, which `none` can block. The following beliefs lead teams astray.

**"The check can't find my model, so ZDR is ruled out."** The request that returns a model's `allowed_modes` exists only on the `bedrock-mantle` endpoint. A model that it doesn't find might be offered solely on `bedrock-runtime`, and its test comes after the mode is `none`.

**"One change covers both endpoints."** `bedrock-runtime` has one data retention setting and `bedrock-mantle` has another. Each is set to `none` separately.

**"Once the mode is `none`, the model checks are finished."** Every model that the check missed still needs a test request. If Amazon Bedrock answers, the account can use that model with ZDR. If the result is a `ValidationException` about the retention mode, put the earlier mode back and contact your Anthropic account team.

**"ZDR also covers our end customers' user profiles."** It doesn't. Eligible end customers' requests carry a user profile ID, but the profiles themselves are outside what ZDR covers.

**"User profiles are locked until we accept the ZDR terms."** The terms aren't needed for that work. A company can create user profiles and send their IDs on requests without accepting them.